**Decision Guide: How Much Approval Authority Should an AI Reviewer Have?**

Anthropic's article "The path to an AI-native SDLC" (December 17, 2026) ties an agent's authority to evidence. These questions follow its guidance.

**Has the agent caught your past bugs?** If not, keep testing by hand, prompting each step, and grade it on your eval set, the test cases that define correct results for your team.

**Does it miss anything serious that your reviewers catch?** Find out in shadow mode: the agent assesses live changes without taking action, and you compare its output with the team's decisions. Anthropic says its own new AI reviewers start this way, with people approving their comments until they trust the reviewer. Claude Approvals (beta) offers an observe-only mode for the same purpose.

**Has it cleared shadow mode?** Then automate, with Claude reviewing before a person approves. Pause if reverts rise.

**Has a rule, a skill or the model changed?** Run the eval set again.

**Is the team at Run, the level where people set limits and policies?** In the Deploy stage, Claude Approvals (beta) applies rules and risk levels set by the team to decide who needs to approve each change and when Claude can approve it. Test impact analysis selects the tests for each PR, and PR Steward (beta) works on review feedback and failed CI checks.

**Does risk rating apply before deployment too?** Anthropic's Run example for Design says it does. For Claude Code, the company said it now planned more in PRs and prototypes than before and less in design docs, acting on feedback from the many internal users who try the prototypes. A team can approve its own project security review if Claude rates the launch low risk.